**Checking an MCP Inspector container from Kubernetes or Compose**

When a Kubernetes probe or a Compose `healthcheck` needs to check a containerized MCP Inspector from outside, it does not have to be given the Inspector's session token. The Inspector offers a token-free request on its web port that returns only `{"status":"ok"}`. Point the orchestrator at this request:

```
GET /healthz
```

The endpoint belongs to the web server, and the Inspector's `--cli` and `--tui` modes have no web server.